**Three kinds of emptiness in Compliance API user preferences**

The user preferences endpoint of the Compliance API (beta, Claude Enterprise organizations only) returns the instructions that members saved for Claude in two fields, `conversation_preferences` and `cowork_global_instructions`. Its responses can look empty in three ways, and each invites a wrong conclusion.

The first is an empty or short page. A response whose `data` array is smaller than `limit`, or has nothing in it, may still have pages after it. The list ends only when `next_page` is `null`, the same point at which `has_more` turns `false`.

The second is a missing member. The default response omits members who set neither value, and it equally omits members whose instructions are withheld.

The third is a `null` value. Under `include_unset=true`, a withheld member appears with `null` in both fields, just as a member who saved nothing does. The response gives no way to tell them apart, so neither an omission nor a `null` shows that a person has no instructions.

Withholding follows from the account's history. A domain claim asks people to move their personal account's data into an organization or start fresh without that data. A member who picked the fresh start is withheld, and so is one who let the response deadline pass. The same applies to a member who started moving personal account data into an organization before September 1, 2026 (UTC), whether or not a domain claim was involved and whether or not the move completed. Any organization can be the one involved, including one beyond the caller's parent organization. Both fields are withheld together, and instructions saved afterward are still treated as absent.